A podcaster asks a show-notes agent to summarize episode 41, then notices that she meant episode 14. The agent is already working, and the app can only display a spinner until the wrong summary is finished. The developer needs one action for saying something and another for cutting the work short.

Claude Managed Agents has a separate event type for each. `user.message` sends a user message to the session, which is how the original request arrived. `user.interrupt` interrupts the agent while it is running. The app sends `user.interrupt` when the podcaster cancels, and her corrected request travels as a new `user.message`.

Both events go to `POST /v1/sessions/{id}/events`. In the Python SDK, they are objects in the `events` list of `client.beta.sessions.events.send(session.id, events=[...])`, distinguished by their `type`.